**What to send when adding a credential to a Claude Tag Bundle**

*First time doing this. What's the minimum I have to provide to add a credential, and can I limit it to part of a site?*

In the Claude Tag API (beta, Claude Enterprise organizations only), `POST /credentials` needs three fields:

- `display_name`, a string that names the credential.
- `allowed_hosts`, a list of strings identifying which hosts receive the credential.
- `auth`, an object carrying the secret and the settings for one credential type.

To narrow things further, add `path_prefixes`, an optional list of strings that says which paths get the credential. Leave it out and the credential applies to every path, so include it whenever only part of a service should receive the secret.